# Code review notes: a shell script that calls the Claude API

A teammate submitted a maintenance script, meant to run once per deploy, that lists agents and skills on Claude Platform using `curl`. The review recommended moving it to the Anthropic CLI (`ant`).

**Choice of tool.** Agents and skills are control-plane resources, meaning relatively static things handled at deploy time or ad hoc. Environments, vaults and files fall in the same group. The CLI suits this work, through calls such as `ant apply`, `list`, `retrieve`, `archive` and `--debug`.

**The hard-coded beta header.** The script types out an `anthropic-beta` value for each request. An `ant` subcommand with the `beta:` prefix attaches the right header automatically, so those lines can go.

**The page loop.** The script loops to fetch successive pages. Since `ant` auto-paginates list endpoints, the loop is unnecessary. The author replied with a plan to keep only 50 results by passing `--limit 50`. That flag merely tells the server how large each page should be, and the CLI would keep fetching further pages. The flag that stops at 50 results overall is `--max-items 50`.

**The `jq` dependency.** The script installs `jq` for a single field extraction. Passing a GJSON path, which is a selector for fields within JSON, to `--transform` covers that case.

**The escaped JSON string.** One request embeds a long text file in hand-written JSON. In `ant` the body can come from typed flags or YAML on stdin, and writing `@path` in a stdin body or a structured flag value pulls in the file's contents.